A decision by a Maintainer, someone who looks after one Model Context Protocol (MCP) component such as an SDK or the documentation, can be vetoed by majority vote of the group one level up. That group meets bi-weekly to make decisions, steers the project's direction and the evolution of the protocol, and is open only to people who deeply understand the MCP specification. Its members are the Core Maintainers, as defined in SEP-932, a Specification Enhancement Proposal created on 2025-07-08 and preserved as a historical record.